Observability and diagnostics is a skill domain of the CockroachDB plugin for Claude Code, one of 9 operational domains across which the plugin's 22+ structured skills are spread. Its marketplace listing places three kinds of work in this domain: range distribution analysis, statement and transaction fingerprint profiling, and live SQL activity triage on CockroachDB clusters.